**Q: Just to confirm before I deploy: the StockPilot workshop agent can't reach files on my laptop, correct?**

Correct. In the StockPilot workshop from Code with Claude 2026, the agent that you deploy runs in a Claude Managed Agents sandbox, which is an isolated container per session with no access to your machine. The inventory CSVs that were uploaded appear inside that container at `./data/`. The agent does have `agent_toolset`, which covers Bash, file read/write and Task, but it has those tools inside the sandbox.